Higher token charges and slower responses are the price of letting Claude reason through a problem before responding. Billing covers all tokens produced while the model thinks, and users wait longer for the reply. In exchange, accuracy on complex tasks goes up significantly. A developer using Claude on Google Cloud's Vertex AI has to judge whether that gain is worth the money and the delay before turning on the feature responsible for it, extended thinking.